Every attempt by a translation agency's terminology agent to open a web page now ends in an error, although nobody edited the agent and the sessions still run to the end. The developer suspects a change somewhere above the agent.

The place to look is the Capabilities page of the Claude Console, at platform.claude.com/settings/capabilities. Organization settings there apply inside Claude Managed Agents sessions (beta header `managed-agents-2026-04-01`). Once an administrator turns off web fetch, each `web_fetch` call returns an error result to the agent. Disabling web search has the matching effect on `web_search` calls. In neither case does the session stop: the agent receives the error and the session continues, which explains why the runs complete.

If the glossary work depends on reading pages, the developer should ask the administrator about the web fetch setting.